The Artifacts permission in a person's role controls what they can do with projects moved from standalone Claude Design to Claude. If the role loses Artifacts after the move, nothing is deleted. The person can still open their projects from a link, export them, and delete them. Editing, changing sharing, and using Claude on the projects are unavailable until the role includes Artifacts again.